**Worked example: a first Claude Admin API call with a key, in Python**

Priya wants to audit the API keys of her Claude Console organization with a script. Auditing keys is a common use of the Admin API, along with automated onboarding and offboarding and workspace access management. The API replaces manual work in the Claude Console with programmatic management of members, workspaces, invites, and API keys, and it serves Claude Enterprise organizations too.

*Getting a key.* Priya holds the `developer` role, which allows playground use and API key management. A Console Admin API key, recognizable by its `sk-ant-admin...` prefix, can be provisioned only by a member with the admin role. The remaining Console roles, `user` (playground), `claude_code_user` (playground and Claude Code), and `billing` (playground and billing details), can't provision one either. Her colleague Tom has `admin`, which combines all of those permissions with managing users, so he provisions the key and runs the script.

The Admin API also accepts a personal key or service account key scoped to the organization. Such a key carries the permissions of the account it is linked to. Both types of key can travel in `x-api-key` or in `authorization: Bearer`.

*Making the call.* Tom stores the Admin API key in `ANTHROPIC_API_KEY`, where the default SDK client looks for it. An access token would go in `ANTHROPIC_AUTH_TOKEN`.

```python
client = anthropic.Anthropic()

organization = client.organization.retrieve()

print(f"id: {organization.id}")
print(f"name: {organization.name}")
```

The script prints the organization's ID and name. To port it, find the same endpoints under `client.Organization` in Go or C#, `client.organization()` in Java or Rust, `$client->organization` in PHP, or `ant organization` in the `ant` CLI.